`graph_client_id=<your-app-guid>` changes which app the Claude Office add-in requests its Entra token as. By default that is Anthropic's multi-tenant app, so the token's `aud` (audience) claim is that app's GUID. With the key set, `aud` matches an app registered in the customer's own tenant. On its own the key still leaves the add-in sending an ID token, which has no `scp` (scope) claim. The claude-for-msft-365-install plugin's consent command covers Anthropic's default app only.